The 5-minute lifetime of a prompt cache entry affects hit rates in Claude's Message Batches API, where requests run asynchronously and cache hits are best-effort. An entry that expires can no longer be reused by later requests. Maintaining a steady stream of requests prevents entries from expiring after those 5 minutes, which makes cache hits more likely.